# How to use Claude in Claude Academy on a Team or Enterprise plan

**Before you start.** An owner of your organization must have turned on the Claude in Academy setting, which controls whether members can use Claude while learning. You also need an eligible seat, and you must sign in to Claude Academy with your account in that organization. Meeting those conditions gives you five features: Ask Claude, Chat with Claude, Visualize, Quiz me, and Knowledge checks.

**Ask a question**

1. Click "Ask Claude." The keyboard shortcut is ⌘K on Mac and Ctrl+K on Windows.
2. Type what you want to know.
3. Press Enter.

When it replies, Claude may take into account the page you have open and how far you have progressed in your course.

**Get help with a specific passage**

1. Select the text in the lesson.
2. Look for the toolbar that appears.
3. Click one of its three options: "Visualize," "Quiz me," or "Ask Claude."

"Ask Claude" is therefore reachable in two ways. You can open it directly with the button or shortcut, or you can start from selected text. Visualize and Quiz me act on a passage, so begin by highlighting the part of the lesson that you want diagrammed or tested.

**If the features are blocked**

The message "Claude in Academy is off for your organization" means the request has to go to an owner of your organization, who can turn the setting on. Anyone who uses Claude with several organizations should also confirm which one they are signed in to, and switch if it is the wrong one.